An engineer at a market-research startup maintains a chat window where analysts at client companies type any question and Claude writes a free-form reply. She is planning to let clients keep safety data in a bucket outside Anthropic, and she needs to know which clients must qualify.

The feature is Enterprise Frontier Safeguards (EFS), which is in beta for customer traffic on Claude Platform, and the term she needs is "promptable." The test asks whether end users can send open-ended prompts and get open-ended output. A yes makes the offering promptable, and her chat window is described by exactly that yes.

The label matters because it affects which customers must be eligible for EFS. With a promptable offering and the startup holding the key and bucket, each client must be eligible.